**syncClaudeAiSkills in Claude Code settings**

`syncClaudeAiSkills` is the Claude Code setting that stops skills in your Claude account from syncing when you set it to `false`. Skills are packages of knowledge and workflows. While the sync is active, it runs when a Claude Code session starts and then checks for changes about every 10 minutes. It is one-way: it reads from your Claude account and never changes anything there. Syncing requires Claude Code v2.1.273 or later and a sign-in with the same Claude account. It doesn't happen with an API key or on a cloud provider such as Amazon Bedrock.